**Briefing: Messaging Between Claude Projects Enters Beta**

On December 22, 2026, Anthropic published an entry in the Claude changelog titled "Projects can now message each other." It announced a beta addition to Projects, a feature of the Claude apps. A user who runs more than one project can now let one of those projects send messages to their other projects. The illustration in the announcement shows a project called Website launch asking a question of a project called Newsletter, with Newsletter's answer coming back into the Website launch chat.

**Who has it.** The beta covers three plans: Pro, Max, and Ultra. The changelog lists the account type as Individual and places the feature in the Claude apps. Anthropic states that messaging between projects may change during the beta, so the behavior described in the December 22, 2026 entry is not guaranteed to stay the same.

**What the user is asked.** The first time a project messages another project, the user is asked for permission. That request offers two options, labeled "Allow once" and "Always allow." In the illustrated case, the first message from Website launch to Newsletter would bring up this request, and the user would pick one of the two options.